**Q: My agent on the Claude API occasionally loops forever, so I stop it after a fixed number of calls. Now those runs return nothing. How do I get an answer out of them?**

Pair the cap with a last-call message. A cap on calls per task is a crude stop for a loop that never finishes: your code enforces it and the model can't see it coming. On the turn before the cap, tell the model that its next call is its last, so it answers instead of being cut off.

Keep the cap above what healthy tasks need. Also check the guidance for your target model first, because some models read harness text inside or straight after a tool result as a possible prompt injection.